List Plugin Marketplaces (`GET /v1/organizations/plugin_marketplaces`), part of the Plugins API for Claude Enterprise organizations, has a rate limit of 300 requests per minute. The limit applies to the organization in which the key was created, or to the parent organization when the key has no organization of its own. It is not reserved for this endpoint: all Plugins API `GET` requests and validation requests share it.